**Harness design, grader design, metrics hygiene: these sound like the same thing to me. How do they differ when auditing an eval for a Claude API app?**

Each group of checks asks its own question. Harness design asks whether the scaffolding is right, meaning the code around the cases that runs the eval. Grader design asks whether the scoring is right. Metrics hygiene asks whether cost and latency are measured correctly. So a concern about how pass or fail is decided belongs under grader design, and a concern about latency numbers belongs under metrics hygiene. Two more groups complete the audit: task design (whether the cases are right) and whether the eval can detect the change you're after.